**Where `claude-lock.json` is written**

`claude-lock.json` appears after the first `ant apply` run of the Anthropic CLI, in whichever directory the command was executed, so that first run belongs at the repository root. It holds the ID of each Managed Agents resource that was applied. Commit it: subsequent runs consult it to update those same resources, which is what prevents duplicates.

```sh
# from the repo root
ant apply agents/summarizer.md environments/cloud.yaml
git add claude-lock.json
```